Dele maintains CI runners for a team that moved to GitLab. He uses the `glab` command-line tool alongside Claude Code and keeps a small script that masks GitLab tokens, because he is unsure which ones Claude Code recognizes as secrets.

Claude Code 2.1.232 (August 13, 2026) added secret redaction for these GitLab token families, identified by prefix: `glrt-`, `gloas-`, `glptt-`, `glagent-`, `glimt-`, `glsoat-`, `glcbt-`, `glft-` and `glffct-`. It also added full redaction of routable `glpat-` and `gldt-` tokens. The same release gave the config store of the `glab` CLI the same sandbox and credential-path protection that `gh`, the GitHub CLI, has. Dele can compare his script's prefixes with that list and run `claude --version` to confirm he is on 2.1.232 or later.